**Q: We picked a database years ago that doesn't fit our workload anymore. I'm guessing Anthropic's tech-debt skill would file that under architecture rather than code. Is that right?**

Yes. The tech-debt skill in Anthropic's Engineering plugin (from the knowledge-work-plugins repository) lists the wrong data store as an example of architecture debt. Its other example for that category is a monolith that should be split. The risk it assigns to architecture debt is scaling limits. Code debt is a separate category in the same skill, covering duplicated logic, poor abstractions and magic numbers, with bugs and slow development as its risk. A poorly matched database belongs with the oversized monolith, not with those code-level problems.